"Which API gives my agent a machine to work on?" asks a developer whose podcast-editing tool needs somewhere to run command-line jobs on show notes. She would rather not run containers herself.

Cloud sandboxes come through the Managed Agents API. That API has beta status and is listed as supporting all models on the Claude API, Claude Platform on AWS, and Claude Models on Google Cloud (Anthropic managed). An environment defines the sandbox configuration, and a session runs the agent inside its own sandbox. In the Python SDK, with an `agent` already created:

```python
environment = client.beta.environments.create(
    name="podcast-jobs",
    config={
        "type": "cloud",
        "networking": {"type": "limited", "allow_package_managers": True},
    },
)

session = client.beta.sessions.create(
    agent=agent.id,
    environment_id=environment.id,
)
```

The `limited` networking shown here lets the sandbox reach package registries and code hosts. The beta header `managed-agents-2026-04-01` is required.